The "documentation flywheel" is Michael Carpenter's name for a knowledge-capture mechanism in the Feature Factory, the system he built at Twilio with Claude Code. It consists of hooks that write suggestions to a file Claude can read, and the suggestions clear automatically when the docs are actually updated. Carpenter said he built it after his first approach, a simple learnings file where he wrote down API quirks and debugging insights, failed within four sessions. His theory is that the system capturing knowledge has to be lower-friction than the discipline it replaces.